**Stopping "workflow" from starting a run in Claude Code 2.1.157**

Typing the word "workflow" in a Claude Code prompt could trigger a dynamic workflow, a background run spread across many agents. Version 2.1.157 gave users two ways to avoid that. For a single prompt, hitting backspace immediately after the trigger keyword dismissed the request rather than erasing a character, matching what alt+w did. To keep the word from triggering a run at all, users could open `/config` and use the new setting named "Workflow keyword trigger".